**Worked example: matching polling questions to The Economist - Graphs**

Suppose that a politics student has four questions about President Trump's standing and wants to know whether The Economist - Graphs, a plugin for Claude built on data from The Economist's Trump tracker, is described as covering them. Each question can be checked against what the plugin's marketplace listing claims.

*Question 1: "How popular is the president right now?"* The listing says that the tool returns the latest figures, and that information on his popularity is available nationally. This question is within the described scope.

*Question 2: "What about in individual states?"* State-level information is listed alongside national information, so this question fits as well.

*Question 3: "How do the numbers on immigration look, and do they differ between younger and older people?"* Immigration is one of the issues that the listing names, together with the economy and health care. Age is one of four breakdowns that it offers for answers; the others are education, race and sex. The listing does not spell out which breakdowns apply to which issues, so the student would have to ask and see what comes back.

*Question 4: "Has his popularity risen or fallen?"* This is a question about a trend, and here the listing attaches a condition. The plugin analyses trends where time-series data, meaning figures recorded at successive points in time, are available. Trend analysis is promised only in those cases.